**A Go or C# request with `Thread` set directly**

Setting `Thread` on a request in the Go or C# SDK for Claude (`thread` in the other languages) without going through the thread helper means the SDK won't continue a paused turn for you. Work sent through the Message Batches API is left alone in the same way, and token counting is excluded too. These three cases are outside automatic resuming, the SDK's handling of paused turns for Resumable Messages, which is in beta.